A freelancer is helping a florist network debug why its order assistant's notifications seem misdirected. The owner is willing to let him inspect the endpoint's configuration but hesitates, wondering if the same view would reveal the secret used for signing.

Granting `aws-external-anthropic:GetWebhook` on Claude Platform on AWS does not reveal it. This AWS IAM action authorizes one route:

```text
GET /v1/webhooks/{id}
```

The response holds the webhook's metadata only. Webhook signing secrets are write-only, so `GetWebhook` does not return them to the freelancer or to any other principal that holds the action. The owner can allow `GetWebhook` for the debugging work and leave out `RotateWebhookSecret`, the separate action that authorizes regenerating the signing secret.